**`RateLimitEvent` and `AssistantMessage.usage`**

`RateLimitEvent` is a typed message that version 0.1.49 of the Claude Agent SDK for Python added, giving rate limit events a message type of their own. `AssistantMessage` changed in the same version: its per-turn `usage` was preserved, which made usage data for an individual turn available on the assistant message itself.